**Questions administrators ask about Claude Platform workspace access**

A workspace is a subdivision of a Claude Platform organization. People hold one role in the organization and may hold roles in individual workspaces.

*Can I give a developer the Workspace Billing role in one workspace?*
No. Workspace Billing cannot be assigned manually, because it comes from holding the organization `billing` role. For organization users and developers, the assignable roles are Workspace User, Workspace Limited Developer, Workspace Developer, and Workspace Admin.

*Can I lower an organization admin's role in a single workspace?*
Not while the person remains an organization admin. The same lock applies to billing members, and neither group can be removed from a workspace. Change the organization role first.

*Is any change allowed for those members?*
One is. A billing member can be upgraded to Workspace Admin without touching the organization role.

*If I remove a user from a workspace, do its workspace keys shut off?*
They do not. Workspace keys are legacy API keys without an owner, and they go on working after the removal.

*Does that hold for Claude Code?*
No. In the Claude Code workspace, which holds Claude Code traffic apart from other API workloads, every key is tied to the member who created it. Removing that member ends the key.

*Do roles and keys work this way on every platform?*
Workspace roles and API keys work differently on Claude Models on Google Cloud (Anthropic managed) and Claude Platform on AWS. A plan that isolates teams through roles and keys has to account for those differences on either platform.